The sole developer of a ticket-booking service has just built the part that processes payments, and she wants it examined with fresh eyes. Anthropic's CLAUDE.md guide for Claude Code, dated November 25, 2025, uses this situation as its example. After implementing a payment processor, it says to instruct Claude to "use a sub-agent to perform a security review of that code" and not to continue in the same conversation.

A subagent keeps its own isolated context. The guide says subagents work best for multistep workflows in which each phase calls for a different perspective. Implementation needs architectural context and feature requirements, while a security review needs attention focused solely on vulnerabilities. Keeping the two contexts separate, in the guide's words, "keeps both analyses sharp."